**Staffing a Zoom Contact Center team**

Putting agents on a Zoom Contact Center team is a POST request, and the API calls it `assignTeamAgents`:

```
POST /contact_center/teams/{teamId}/agents
```

Switching the method to DELETE unassigns agents (`unassignTeamAgents`), and switching to GET shows the team's agents (`listTeamAgents`). Supervisors are handled the same way at `/contact_center/teams/{teamId}/supervisors`. Assigning them is POST `assignTeamSupervisors`, unassigning them is DELETE `unassignTeamSupervisors`, and listing them is GET `listTeamSupervisors`.